**Is "one profile per customer organization" always the whole story in Linked billing, or are there setups where I create the profile differently?**

**Answer:** Two situations change the user profile that you create: having a profile for each person, and reselling API access. If either describes your product, look up Anthropic's guidance for that case before you create profiles.

Otherwise, the basic approach for Linked billing (beta on the Claude API) holds. A user profile is a record in your own Claude organization that stands for a customer, and you create one for each customer organization that will link, sending a name and your own customer ID as `reference_id`. Teams sharing a Claude organization share a profile, and you can reuse an existing profile unless it's archived.